**Q:** Any house rules in math-olympiad for proofs by contradiction, or for bounds on integers?

**A:** There is one for each among the style conventions of the math-olympiad skill, from Anthropic's claude-plugins-official repository. A contradiction proof should state the false assumption plainly, as in "Suppose, for contradiction, that…", and should flag the collision just as plainly, as in "We are led to the contradiction 0 > 0." For integers, the convention is that "Integer bounds earn the ceiling": if d ≥ n/k and d is an integer, write d ≥ ⌈n/k⌉, rounding the bound up. The skill calls this "Free sharpness." In LaTeX the sharpened bound is:

```latex
$d \ge \lceil n/k \rceil$
```